**Are dynamic workflows always on for a self-hosted Managed Agents server?**

*I build multiagent setups on hosted Claude Managed Agents and am porting one to a server another team operates. Can I count on dynamic workflows being there?*

Don't count on it without checking. Multiagent orchestration is how an agent hands work to other agents, and the hosted guide's examples are your starting point for it. On a self-hosted Claude Managed Agents server, however, the server's settings can limit dynamic workflows or turn them off entirely. Since another team operates your server, ask them how dynamic workflows are configured before you move an application that relies on them.